**Q: I manage a book of accounts and want Claude Cowork to tell me which ones look healthy. I saw /call-summary in the Sales plugin. Is that the one to use?**

The skill for that job is /pipeline-review, which is also in the Sales plugin for Claude Cowork. It scores account health from four inputs: usage, tickets, NPS and the success plan. /call-summary does something different, clustering a folder of call transcripts into themes with counts and quotes.

Both belong to the plugin's set of 8 skills for account research, call prep, pipeline review and account health. If plugins at your company are managed by an admin, the Sales plugin may not be available to you yet.